Anyone should be able to find out what was decided about Model Context Protocol (MCP) transports, where a proposal stands, and what reasoning supports it. That material either lives in the `modelcontextprotocol/transports-wg` repository on GitHub or is reachable through a link from there. Keeping it publicly discoverable in this way is a success criterion of the MCP Transports Working Group.